**Is there a separate Bedrock client class in the Anthropic Java SDK, or do I reuse the usual builder?**

Use `AnthropicOkHttpClient.builder()` and pass it a Bedrock backend. Import `com.anthropic.bedrock.backends.BedrockBackend` and supply `BedrockBackend.fromEnv()`:

```java
AnthropicClient client = AnthropicOkHttpClient.builder()
    .backend(BedrockBackend.fromEnv())
    .build();

MessageCreateParams params = MessageCreateParams.builder()
    .model("global.anthropic.claude-opus-4-6-v1")
    .maxTokens(1024L)
    .addUserMessage("Name three uses for a hash map.")
    .build();

Message response = client.messages().create(params);
```

The request goes through `client.messages().create(params)`, and the model value is an Amazon Bedrock model ID, here for Claude Opus 4.6. Models numbered 4.6 or lower don't support API version `2026-10-21` on Bedrock, so keep `com.anthropic:anthropic-java` and `com.anthropic:anthropic-java-bedrock` pinned to major version 2.